**What do messages look like in an Inference hooks request?**

*I assumed there'd be a `tool` role for tool output, but I can't find one.*

There isn't one. In the frames that Inference hooks (Claude Enterprise only) post to your AI security server, every entry in `messages` has a `role` of `user` or `assistant`. Tool results sit under `user`, the same arrangement as the public Messages API content model.

Each entry also has `content`, an array of blocks that you tell apart by `type`: `text`, `tool_use`, `tool_result`, and `attachment`. A `text` block carries its content in a field named `text`:

```json
{
  "role": "user",
  "content": [
    { "type": "text", "text": "Summarize the attached report." }
  ]
}
```

To find tool output, look through `user` messages for blocks whose `type` is `tool_result`.